**Q: I've shipped a few AI features, and our tests never seem to tell us how a model will behave once real users have it. Wasn't that the problem Replit's Code with Claude talk was about?**

Yes. The Code with Claude session on evaluating Replit Agent started from the claim that most teams shipping AI products can't build evals, meaning tests of model performance, that predict how a model will actually perform in production. Michele Catasta, President & Head of AI at Replit, shared how his team closed that gap with ViBench, a public vibe-coding benchmark that scores whether the generated app works. He also covered the offline/online evaluation loop behind Replit Agent.